**Q: Hi! My support bot unlocks a refund tool only after the order is found. How do I give Claude Opus 5.6 that tool later in the chat without breaking things or losing my cache?**

Add the tool in a system message instead of changing the request's `tools` field. This pattern is in beta, so send the beta header for your platform with the request. Removing a tool works the same way.

The reason is the prefix check on Claude Opus 5.6: when you send a thinking block back, the Claude API verifies that the system prompt, `tools`, and messages before it haven't changed, and by default a mismatch returns a 400 error. A system message is appended to the conversation, so earlier content stays intact and your prompt cache hits are kept.